**How much faster did Charm Industrial's carbon credit verification get with Claude?**

It went from 3-6 months to days, according to Anthropic's case study on the company. Charm Industrial sells carbon removal credits, which are verified certificates for a ton of CO₂ permanently removed from the atmosphere, and verification was one of its most pressing operational challenges. Charm's automated verification system, which uses Claude, cut audit completion time from months to days. The case study reports two financial effects for Charm Industrial: faster revenue recognition and improved cash flow.